Editing requests in the Claude apps work best for your usage limits when the entire text is sent in one message rather than broken up. Anthropic lists this among its best practices for writing assistance. Usage limits determine how many messages you can send and vary by Claude plan. If you have an essay for Claude to edit, for example, send the whole essay at once instead of one section per message.